Three verdicts are available for each row when an existing patent claim chart is reviewed: `supported`, `weak` and `unsupported`. Reaching one means checking the support for the mapping, the accuracy of the pin cite and whether the whole element is accounted for, then identifying the strongest counter and the rebuttal opportunity. The chart's vulnerabilities are reported along with the verdicts. This procedure is the Audit, Step 7 in the review sub-mode of `/claim-chart`, from the litigation-legal plugin in Anthropic's claude-for-legal repository.